`kms:DescribeKey` is the one KMS action that the verify role of a customer-held Amazon S3 bucket holds without a `kms:ViaService` condition, in the CloudFormation template for Enterprise Frontier Safeguards (EFS) on Claude Platform. It applies to the stack's key. The transcripts and review roles lack it. What all three roles share is `EncryptAndDecryptThroughS3`, which grants `kms:GenerateDataKey` and `kms:Decrypt` on that key only under this condition:

```yaml
StringEquals:
  kms:ViaService: {"Fn::Sub": "s3.${AWS::Region}.${AWS::URLSuffix}"}
```